An admin opens claude.ai's administrative settings, tries to set up a new channel for Claude Tag, and is refused. Removing an existing channel from Claude Tag fails too, unless that channel has a setting that stops the Claude Tag API (beta, Claude Enterprise only) from removing it. Both refusals come from Claude Tag read-only mode being on. The mode doesn't prevent deleting a channel in Slack, which takes it out of Claude Tag as well.